A scheduling feature that Noor shipped for a community sports league broke twice on situations she hadn't pictured, once on a double-booked court and once on a team with no players listed. She is about to build the playoff bracket and wonders whether a slower start would pay off.

The test-driven development workflow in Claude Code suits her worry. In it, Noor shares the relevant files, asks Claude to think of test cases without writing code, has it implement the tests she selects as relevant, and then asks for code that passes them. The trade-off is that this approach requires more upfront effort. In return it dramatically increases Claude's effectiveness, and it helps ensure that the code is robust and handles edge cases that she might not have considered initially.